Weekly sales of 20, 35, and 61 units are rising, so their average understates future demand. In an invented Claude Platform example, these figures belong to product MUG-7, which has 140 units in stock and a 2-week lead time from supplier SUP-2. The version of Claude that thinks only before its first tool call says the stock should last. The version that also thinks after each result spots the growth, reasons that 2 weeks of it need more than 140 units, and predicts a likely sellout in the second week. The second behavior is interleaved thinking.